Google Search Console by Markifact, a plugin in the Claude marketplace, includes three items. The first is a connector named Markifact, which connects to `api.markifact.com`. The other two are components named `getting-started` and `google-search-console`. All three appear under the heading "What's included" on the plugin's marketplace listing.